**Is Resumable Messages generally available on Bedrock's runtime endpoint? And which of the two APIs do I call for it?**

It is available, but as a beta rather than a generally available feature. Amazon Bedrock's `bedrock-runtime` endpoint has two APIs, `InvokeModel` and `Converse`, and Resumable Messages is used through the InvokeModel API.

If you work with one of Anthropic's SDKs or the `ant` CLI, you are already on the right API, since both call InvokeModel on this endpoint. One detail applies to betas on InvokeModel in general: it reads them from the `anthropic_beta` array in the request body, not from a header. An application written against Converse should plan on an InvokeModel call for Resumable Messages.